"Prepared April 24, 2025 · For review by your accountant · Not tax advice" is the line that heads a Q2 2025 estimate written for a fictional sole proprietor. The document then covers net profit so far and annualized, the business type assumed, self-employment tax, estimated federal income tax, the total annual liability, the payment for the quarter, a safe harbor note and the assumptions made. It is the estimated tax summary delivered in the final step of the example in tax-season-organizer, a skill in Anthropic's Small Business plugin.